**`/blocks/{id}/children` in the Notion API**

`GET /blocks/{id}/children` lists a Notion block's direct children only. Its parameters are `start_cursor` and `page_size`, which can be at most 100. To reach nested content, the notion-api skill in anthropics/claude-tag-plugins says to recurse on blocks marked `has_children: true`. `PATCH /blocks/{id}/children` appends blocks to the end, with a maximum of 100, using this body:

```
{children: [...], after?: "BLOCK_ID"}
```